**Can I cite Anthropic's AI fluency numbers as showing how people in general use AI?**

No, that would overstate them. The sample behind Anthropic's AI Fluency Index (February 2026) consists only of Claude.ai users who had multi-turn conversations during a single week in January 2026. Anthropic cautioned that these users likely skew towards early adopters who are already comfortable with AI and may not represent the broader population, so the results are a baseline for that group, not a universal benchmark. One week of data also can't capture seasonal or longitudinal effects, and the Claude.ai focus means the study doesn't capture how people interact with other AI platforms.